**Replying to `endpoint.url_validation` from Zoom**

When Zoom sends an `endpoint.url_validation` event, the endpoint answers with a JSON object holding two fields. One is `plainToken`, echoed from the event's payload. The other is `encryptedToken`, produced by running HMAC-SHA256 over `plainToken` with the webhook secret and encoding the digest in hex:

```ts
const encryptedToken = crypto.createHmac('sha256', secret).update(plainToken).digest('hex');
```

The response is sent with `res.json({ plainToken, encryptedToken })`. In the partner-built Zoom plugin in anthropics/knowledge-work-plugins, this reply is the first branch of the `ingestWebhook` example.